Despite the name, a Claude Code cloud scheduled task does not need a schedule. A task whose only trigger is an API trigger runs when its endpoint is called. A task whose only trigger is a GitHub trigger runs when a matching repository event occurs. The Schedule trigger is one of three options and can be left off. These tasks, formerly routines, are in research preview.